**What comes back when a project document is retrieved**

Retrieving a project document through the Claude API's Compliance API yields five pieces of information: which document it is, what its text says, when it was created, what the file is called and who created it. In the response of `GET /v1/compliance/apps/projects/documents/{document_id}`, these map in that order to the top-level fields `id`, `content`, `created_at`, `filename` and `user`.